**We've been running everything in the Default Workspace on Claude Platform on AWS. Can I just attach my KMS key there so all our existing data is under it?**

No, for two reasons. The Default Workspace can't take a customer-managed encryption key (CMEK). And attaching a key doesn't move older data under it: existing data stays under Anthropic's key.

You need a workspace other than the Default Workspace that has no key attached yet. An existing workspace meeting those conditions qualifies, but whatever data it already holds remains under Anthropic's key. A new workspace is the ideal choice for that reason, so create one and attach your AWS KMS key to it.